A one-hour cutoff made sense when Nadia's Linux server was shared with interns. Now her two remaining researchers keep losing overnight work, seeing `Claude Code on <host> stopped before finishing` in the morning. She considers setting the number of minutes to zero.

The cutoff is the shorter time limit for no connection in Claude Desktop SSH remote sessions, stored as `unattendedLimitMinutes` in a settings file on the host. A value of `0` is an error, and so is an empty file. To turn the limit off, Nadia deletes the file as root on the host:

```bash
rm -f /etc/claude-desktop-ssh/settings.json
```

This removes only the shorter limit. The remote server (Claude Desktop's process on the host) and its Claude Code engines still stop after 30 days with no connection from Claude Desktop.